**Structured outputs and strict tool use: two changes in Claude Opus 5.6**

Structured outputs and strict tool use both differ on Claude Opus 5.6. At request time, most keywords that aren't part of JSON Schema, `nullable` among them, return a 400 error even if Claude Opus 5.5 accepts them; remove or replace them. At response time, a rare mismatch with the schema can end with the stop reason `schema_enforcement_failed`, which Claude Opus 5.5 doesn't return. Amazon Bedrock gives an error in that case instead. Check the stop reason before parsing JSON or running a strict tool call.